Delete chat, a Compliance API endpoint for Claude Enterprise organizations, permanently removes a claude.ai chat. In the unified Claude experience, a chat's deletion also takes almost all of the files that Claude gave the user. Two exceptions apply. A file stays when another chat or project in the same organization uses it. Files that Claude gave before October 8, 2026, can also remain, whichever way the chat was deleted.